**How to write a first rubric for a Managed Agents outcome**

Claude Managed Agents (beta) requires a `rubric` on every `user.define_outcome` event, the event that gives a session a deliverable and starts an iterate, grade and revise loop. Having no rubric ready is not grounds for dropping the outcome. Two routes produce one.

*From an example.* If a known-good artifact exists, ask Claude to analyze it, then convert what it finds into criteria.

*From the task description.* Draft 5-10 concrete criteria that cover three areas: the artifact's format, its required content, and its quality floor. Label the draft as a starter rubric so that whoever owns the code tunes it.

Either way, phrase each line so it can be graded alone, since the grader scores criteria independently and fuzzy wording leads to noisy loops. This Python SDK example sends a starter rubric to an existing session:

```python
# Starter rubric: tune before relying on it
RUBRIC_MD = """
- Output is a single CSV file
- CSV has a header row
- CSV has a `name` column
- CSV has a numeric `price` column
- No row has an empty `price`
- No product name appears twice
"""

client.beta.sessions.events.send(
    session_id=session.id,
    events=[
        {
            "type": "user.define_outcome",
            "description": "Produce a CSV price list of the product catalog",
            "rubric": {"type": "text", "content": RUBRIC_MD},
            "max_iterations": 5,
        }
    ],
)
```

`max_iterations` is optional, with a default of 3 and a maximum of 20. When the cap is hit, the `span.outcome_evaluation_end` event that reports the grader's verdict has the result `max_iterations_reached`. The grader runs no more cycles after that. The agent may still make one final revision before the session goes `idle`.